A `memory_store` entry in a session's `resources[]` attaches a memory store (public beta) to a Claude Managed Agents session. The store, a persistent collection of small text documents, is then mounted into the session's container as a filesystem directory. The agent reads from it and writes to it using its ordinary file tools, and a note in the system prompt lets it know the mount exists. In Python:

```python
session = client.beta.sessions.create(
    agent=agent.id,
    environment_id=environment.id,
    resources=[
        {
            "type": "memory_store",
            "memory_store_id": store.id,
            "access": "read_write",
        }
    ],
)
```